`AWS_ACCESS_KEY_ID`, `AWS_SECRET_ACCESS_KEY` and `AWS_SESSION_TOKEN` are the environment variables in the AWS default credential provider chain, and they can supply credentials for SigV4 request signing on Claude Platform on AWS. The chain also includes two files: `~/.aws/credentials`, the shared credentials file, and `~/.aws/config`, the shared config file, which covers SSO and `credential_process`. Whichever you pick, configure the credentials with a method that the SDK supports.